**Q: My understanding is that the Fingerprint connector for Claude is only for analysts looking at fraud data, and it has nothing to offer while I'm integrating Fingerprint into my app. Correct?**

No, it covers integration work too. According to its Claude marketplace listing, developers can use the Fingerprint connector (the Fingerprint MCP Server) to build and integrate Fingerprint into their applications. Claude gives guidance on setup, configuration and best practices, and the developer gets it without leaving the conversation. One of the listing's suggested prompts targets exactly this case: "Help me implement Fingerprint to protect my site." Developers are named as an intended audience for the connector, together with fraud analysts and security teams.